**Automatic updates from GitLab, with or without a stronger token**

Samir's consultancy syncs its plugins from gitlab.com to claude.ai, and he wants each push to flow through without manual work. The token he was handed can read the project but nothing more.

Organization plugin sync gives him two routes through the GitLab configuration, which is in public beta. For Claude to create the webhook itself, the access token needs the `api` scope if it is a legacy token, or **Webhook: Create and Delete** added if it is a fine-grained token. The Maintainer role is required in both cases.

Samir can also keep the token he has. **Sync automatically** still works with a token that can't create webhooks, and it begins once the webhook for the marketplace (the synced plugin project) has been added in GitLab. Claude shows a webhook URL and a token to enter under **Settings > Webhooks**.